**Why a work center's cell may be null**

A null cell in the Claude for Manufacturing consolidated dataset can mean that the work center is missing from the plant's map. Such a work center is called out by name, and its name is not used to guess a cell. The map in question is the `Machine classes` table of the Plant context (the plant's setup profile), read through two columns, `Work centers` and `Cell`. The skill that performs the lookup is `data-consolidate`.